**Worked example: sorting Claude configurations after the quick first pass**

A team is running a measured latency search on its Claude API workload. Each configuration pairs a model with an effort level and a thinking setting. The quality bar, the margin under it, the noise and the cost limit per task were all fixed in advance.

Before the pass, the team sent roughly twenty requests per configuration across its task types, noting only whether the API accepted them, the tokens and the seconds. Those figures priced the candidates and showed minutes, not dollars, to be the binding limit. The pass itself used a stratified subset, big enough for the chosen percentile, with the hardest tasks retained.

Five hypothetical results came back:

- **A** scored below the bar by more than the margin. It is dropped.
- **B** was slower than D by more than the noise, with no better quality and no lower cost. It is dropped.
- **C** cost more than the limit by more than the noise. It is marked "above your cost limit" and receives no full pass.
- **D** was within the limit and above the bar. It continues.
- **E** was slower than D but cheaper, so it is no clear loser. It continues.

D and E go to the full eval, and the plan is re-priced from what the quick pass cost. Suppose D proves best within the cost limit while E is best at no more than today's cost. Both are carried forward, together with any configuration tied with either of them.